Haiku 4.5 was the model that every provider returned for Claude Code's Haiku alias in versions earlier than v2.1.154. Users on the Anthropic API moved to Haiku 5.5 when v2.1.293 shipped, an update limited to that provider. The alias whose target changed in that release was `haiku`, the short name for choosing Haiku without typing a version number.